A reviewer checking one sentence of Claude's summary wants to see the fetched wording that supports it. When web fetch citations are enabled in a Messages API request (they are off by default), the text block with that sentence can supply it. An entry names the document through `document_index` (for example `0`) and `document_title`, bounds the passage with `start_char_index` and `end_char_index` (for example `1234` and `1456`), and quotes it in `cited_text`. These entries have the type `char_location` and belong to the block's `citations` array.